Planning a CI job for a language-tutoring app, an engineer has to tell the security reviewer which credential the pipeline will use to manage its connections to internal MCP servers. Her first draft says "organization admin key stored as a pipeline secret."

That draft needs to change. On Claude Platform, all MCP tunnels endpoints (the feature is in research preview) require an access token obtained through Workload Identity Federation, abbreviated WIF, and that token must carry the `workspace:manage_tunnels` scope. Admin API keys are not accepted.

The pipeline therefore obtains a WIF-exchanged token with that scope and sends it on each call to `/v1/tunnels`:

```
Authorization: Bearer <token>
```

The `anthropic-version: 2026-10-21` and `anthropic-beta: mcp-tunnels-2026-06-22` headers go with it. This token applies to Claude Platform; a tunnel in Claude Enterprise has its own tunnel credentials.